**Q: I'm watching events from a Claude Managed Agents session to catch domain-filter hits. I see errors for fetches but nothing for searches. Is the search filter broken?**

That pattern is the expected behavior, because the two web tools enforce their domain lists (`allowed_domains` or `blocked_domains` on the tool's `configs` entry) differently at run time. When `web_fetch` is called for a URL outside its list, the agent gets an error result: the `agent.tool_result` event has `is_error: true`, and its content names `url_not_allowed`. `web_search` raises no error for filtered hosts. It silently omits results outside its list. You can detect blocked fetches by looking for `url_not_allowed` in error results, but a filtered search result simply doesn't appear.